Anthropic's bulk migration off the legacy memory experience produced memory activities that were first attributed to each memory's owner, through a `user_actor`. Records already written stayed that way, because the change of September 28, 2026, was not retroactive. From that date, the Claude Compliance API Activity Feed attributed newly recorded migration activities to a `system_actor`, with `service` set to `memory-migration`.